**Report template: the first page of a preserved-thinking migration**

This template suits an application on the Claude API that runs a model with preserved thinking, such as Claude Haiku 5.5 or Claude Mythos 5.2. On these models, editing the system prompt, tools or earlier messages invalidates the `thinking` blocks that come after the edit.

**Header: three items, settled before other work**

- *Scope.* Either the files and directories that the requester named, or every place that builds `system`, `tools` and `messages` between two requests of one conversation. List traffic classes separately, since an interactive chat path and a background agent loop are different harnesses even on one key. Record the platform and the model.
- *Quality bar.* Take it from the request or the repository where they answer it, and ask the application's owner where they don't.
- *Baseline.* It may be marked as pending at first. Capturing real request bodies and running live replays need the owner's involvement or approval.

**Body: one row per cause**

| Cause | Tier | Reasoning lost |
|---|---|---|
| System prompt re-rendered with a counter | 1 | measured value |
| Tool set changed mid-conversation | 2 | measured value |
| Reminder injected, then stripped | 2 | measured value |
| Background compaction | 3 | measured value |

Each row names a cause because severity tiers, which run from 0 (not an edit) to 4 (stop doing it), describe causes. No individual conversation receives a tier.

Group the rows by tier first. The last column orders rows only inside a tier, so here it decides which of the two Tier 2 causes is listed ahead of the other and has no effect on the remaining rows. Tier 0 items, such as retries, reordering the `tools` array and server-side context editing, stay out of the report.